**Showing Claude Code an error instead of describing it**

Typing out "there's a red box about a null reference near line 47" is slower and vaguer than showing the box. When something visual breaks, take a screenshot and hand it to Claude Code directly, since it can see images. The same goes for a whiteboard photo, a Figma export or a mockup of a UI. To get the picture into the terminal prompt, either drag the file in or copy it and press Ctrl+V, which is the paste shortcut even on macOS, in place of Cmd+V.